# The spend limit increase request object and how it gets resolved

In the Claude API's beta organization endpoints, a member's request for a higher spending cap is represented by an object of type `spend_limit_increase_request`. The Approve Spend Limit Increase Request endpoint returns this object. Its fields are `id`, `actor`, `created_at`, `period`, `resolution`, `resolved_at`, `resolved_by`, `spend_limit`, `spend_summary` and `status`. The `actor` is whoever submitted the request, and `status` is one of `"pending"`, `"approved"` or `"denied"`.

How the request ended is recorded in `resolution`, which stays `null` for as long as the request is pending. After that it takes one of two forms.

The first form has `type: "decision"` and covers every outcome other than automatic approval. An approve or deny call to the API produces it, and so does an admin's action in claude.ai or an action by Anthropic.

The second form marks a request approved automatically under the organization's auto-approval setting. In that case the member's per-user limit for the request's `period` went up by a fixed amount for the rest of that period. While the raise lasts, the limit's `auto_raise` field says when it expires.

Who approved or denied the request is recorded separately, in the nullable `resolved_by` field. It identifies either a user within the organization or a scoped Admin API key acting on the organization's behalf. A user entry has null `name` and `email_address` values when the underlying account is unavailable or has been deleted. Its `deleted` flag is true only for deleted accounts.